An IT administrator at an architecture firm keeps a spreadsheet of every software supplier, with one column recording whether the supplier holds a recognized credential for managing information security. The row for Anthropic is blank, and the firm's designers want to start using Claude for Work.

The entry that belongs in that column is ISO 27001:2022. Anthropic maintains this credential, which covers Information Security Management, for commercial products such as Claude for Work and the Anthropic API. The administrator should record the full identifier, including the year 2022, and avoid mixing it up with ISO/IEC 42001:2023, a separate Anthropic credential that covers AI Management Systems.

To attach evidence to the spreadsheet row, he can go to Anthropic's Trust Portal, which offers more information and accepts requests for copies of compliance documentation.